A data analyst at a design agency is planning a lookup table before he builds an adoption dashboard. He expects the same integration to turn up under several spellings, depending on where the usage came from, and wants to merge them himself.

The Claude API's Get Connector Usage endpoint, `GET /v1/organizations/analytics/connectors`, already does this kind of merging. It normalizes connector names from their various sources, so "Atlassian MCP server" and "mcp-atlassian" both appear as "atlassian". His dashboard should therefore look for "atlassian" in the `connector_name` field rather than either original spelling. One case still needs care: some rows carry an opaque connector id in `connector_name` instead of a readable name, and `connector_display_name` holds the resolved name for those rows.

The endpoint is available to organizations on a Claude Enterprise plan and requires an API key with the `read:analytics` scope.